**`/heapdump` is a hidden Claude Code command**

`/heapdump`, which writes a JavaScript heap snapshot and a memory breakdown for diagnosing high memory usage, is hidden from Claude Code's command menu. That menu is the list that opens when you type `/`. To run the command, type the complete name at the start of your message:

```
/heapdump
```

Of the files it produces, share only `-diagnostics.json`, because the `.heapsnapshot` can hold your full conversation and credentials.